**Watching a workspace for setting changes and removal**

Monitoring one Slack workspace or channel in Claude Tag comes down to matching its `cagt_` agent ID against the `agent_id` field, which setup, setting-change and removal events all carry. In the Activity Feed, a changed setting shows up as `ccr_agent_updated`, and a removal shows up as `ccr_agent_deleted`. The original setup is `ccr_agent_created`.